A market researcher runs online focus groups and wants transcripts that show who said each line. Her developer has only a recording with all voices blended, which gives no such labels.

The Zoom Video SDK for Windows has a callback for one person's audio: `onOneWayAudioRawDataReceived(AudioRawData* data, IZoomVideoSDKUser* user)`. It delivers audio from a specific user, with `data` holding the PCM samples and `user` identifying whose they are. The raw audio capture guide in the Zoom plugin, from Anthropic's knowledge-work-plugins repository, calls it best for transcription per speaker and notes that it requires special setup.

```cpp
void onOneWayAudioRawDataReceived(AudioRawData* data,
                                   IZoomVideoSDKUser* user) override {
    m_audioCapture->OnUserAudio(data, user);
}
```

In the guide's example, the helper method `OnUserAudio` prints the name from `user->getUserName()`, and a comment there says that the code could write to separate files per user.